**Creating a cloud container and an agent definition in Python**

For a cloud container with limited networking in Claude Managed Agents (beta), pass `{"type": "cloud", "networking": {"type": "limited"}}` as the `config` of `client.beta.environments.create`. To bundle a model, system prompt and tools into a reusable definition, identified afterward by an ID with the `agent_` prefix, call `client.beta.agents.create`.

```python
from anthropic import Anthropic

client = Anthropic()
env = client.beta.environments.create(
    name="shopping-demo",
    config={"type": "cloud", "networking": {"type": "limited"}},
)
shopper = client.beta.agents.create(
    name="Personal Shopper",
    model="claude-sonnet-4-6",
    system="Help the customer find products that match their taste and budget.",
    tools=[
        {
            "type": "agent_toolset_20260401",
            "default_config": {
                "enabled": True,
                "permission_policy": {"type": "always_allow"},
            },
        }
    ],
)
```